Pro, Max, Team, and Enterprise are the Claude plans that give access to Claude inside a spreadsheet, and on all four the release status is general availability. Someone who holds one of these plans and wants Claude's help with a workbook while staying in Microsoft Excel should look for Claude for Excel, the add-in that integrates Claude into the spreadsheet workflow.